**Q: Survey respondents say they love a feature, but analytics show hardly anyone opens it. Am I right that Anthropic's research synthesis skill would weigh the usage numbers more heavily?**

Yes. The synthesize-research skill in Anthropic's product-management plugin tells Claude to distinguish between what users say and what they do, and it states that "Behavioral data is stronger than stated preferences." Behavioral data means records of what people actually did, such as usage analytics, while stated preferences are what they report, as in a survey. In your case the low usage counts as the stronger evidence. The survey result is not simply discarded, though: when sources disagree, the skill also asks Claude to report the disagreement honestly and investigate further rather than choosing one source.